The `zoom-apps-sdk` skill in the partner-built Zoom plugin gives quick-start code that wraps the Zoom Apps SDK's `config()` call in try/catch. If the app is not running inside Zoom, the catch block logs the error and calls `showDemoMode()`, a fallback preview. In the CDN example, where `sdk` holds `window.zoomSdk` and `init()` contains the `config()` call, startup happens on `DOMContentLoaded`, and demo mode also appears after 3 seconds if the SDK object is missing:

```javascript
document.addEventListener('DOMContentLoaded', () => {
  init();
  setTimeout(() => { if (!sdk) showDemoMode(); }, 3000);
});
```